Recalling a pricing decision from last week's meeting, checking where things stand with a customer over every call, drafting a follow-up email from today's call, and finding out what a roadmap slide showed in a planning meeting are four tasks suggested for one Claude plugin. The examples, two of which use a company named Acme, come from the Claude Marketplace listing for Granola, an AI notepad for meetings. Seeing slides shared in meetings depends on Granola's Snapshots feature being turned on.